**Claude Cowork: delegating whole pieces of work**

Claude Cowork is an Anthropic product that lets a user delegate complete, multi-step work to Claude. The unit of delegation is the whole job with all of its steps. Preparing for a major call is one example: Claude pulls context from the user's calendar, Slack, email and past meeting notes as parts of one larger task. The user can stay involved and give input along the way, or let the task run on a schedule.